**Our rollback plan for Claude Fable 5.2 is to send live conversations back to Claude Fable 5.1 if something looks off. We tried it in staging and saw zero errors, so we're covered, right?**

An empty error log doesn't prove that. When a conversation moves from Claude Fable 5.2 back to Claude Fable 5.1, the thinking blocks from 5.2 (the blocks that carry the model's reasoning) are dropped, and no error is raised. The conversation carries on without that reasoning.

Claude Fable 5.1 isn't unusual here: most models can't read Claude Fable 5.2's thinking blocks. As part of the migration, list each place where a router, a fallback or your rollback path hands a conversation to another model, and check which of those switches keep the reasoning.